The Claude connectors directory, Anthropic's list of outside apps that can be linked to Claude, accepts submissions. In its April 23, 2026 announcement, Anthropic invited anyone who builds a product that would be useful in Claude to submit it there. The same announcement pointed to Anthropic's Help Center for information on getting started with connectors, along with security and privacy best practices when connecting data sources to Claude.